**How to assemble a handoff with the On-Call Kit `handoff` skill**

These steps follow what the `handoff` skill in Anthropic's On-Call Kit instructs Claude to do when it writes the weekly on-call handoff. `STACK.md` is the kit's generated file that maps each capability, such as the pager, to the tool the channel has connected.

1. **Set the window.** By default the shift window is the week since the last handoff.
2. **Sweep every capability in `STACK.md`.**
   - `pager`: every page and incident, with state, severity and resolution.
   - `alert-channels`: what fired, what people said, and what never got a thread.
   - `code`: merges/PRs touching on-call-relevant paths, reverts and deploys.
   - `metrics`: the week-over-week trend of the health signals in `ONCALL.md`.
3. **Read the written record.** Include every `lessons.md` entry appended during the shift and each incident record's history over the window.
4. **Cross-reference for orphans.** An orphan is an item with no counterpart elsewhere: an alert with no thread, a lessons entry with no incident, or a metric trending wrong with no alert. These are usually the things to watch.
5. **Fill in "Watch this week".** List the 1–3 things most likely to page the incoming on-call. Each needs a reason and a link to its pattern, either a `lessons.md` tag or a reference file.
6. **Fill in "Start here".** Name the single highest-priority open item, its current state and its next action.
7. **Write the full doc.** Each incident gets three parts: what happened (one fresh-reader sentence, with links), what it means (pattern or one-off, and any systemic risk), and what you should do (nothing, monitor, or a named action).
8. **Rank the open items** by "will this page you?" and not by age.
9. **Call out preventable repeats** as playbook gaps, with proposed reference-file amendments. This is the kit's rule 9: fix the playbook, not just the incident.